Claude Haiku 5.5 subagents lowered both cost and pass rate for Claude Opus 5.5 on Anthropic's 134-task coding benchmark on Claude Managed Agents, measured against Claude Opus 5.5 alone at `medium` effort. With no added prompt, cost was 30% less (95% interval 27% to 33%) and 3.3 percentage points fewer attempts passed (0.8 to 5.8). With a delegation system prompt, cost was 32% less (29% to 35%) and 4.2 points fewer passed (1.3 to 7.1). These costs omit the evaluation's extra check on tool calls; counting it, the saving with the prompt is 27%.